**Earning the label "Not publicly available"**

Before an efficacy or safety field for a marketed or late-stage (Level 1–2) competitor can read "Not publicly available", two checks must happen: a look at the canonical source, and one or more searches meant to prove the absence claim wrong. Without both, the item remains a gap instead of counting as researched, and fillers like TBD or Unknown are not permitted. The anti-fabrication protocol and Absence_Claims in `00-research-standards.md` set this requirement, which the asset-comps skill in Anthropic's anthropics/life-sciences repository applies in its Research phase.